An operations manager at a logistics company wants to know how much of their spreadsheets Claude touches, and how often it tries to write while someone is still typing in a cell.

Office agents telemetry covers both questions for Excel once it is routed to a custom OpenTelemetry collector, an option for Claude Enterprise organizations and Amazon Bedrock, Google Vertex AI or gateway deployments. On Excel, where `agent.surface` is `sheet`, the `agent.tool_execution` span for each tool call includes `sheet.cells_read`, `sheet.cells_written` and `sheet.cells_copied`. Only Excel adds these attributes; Word, PowerPoint and Outlook spans don't have them.

For the overlap, her administrator counts `office_agent.cell_edit_collision_total` span events. These timestamped markers appear when a user is mid-cell-edit while a tool tries to write.